# Maintainer's reply: why our package will not alias `httpx` for you

*An illustrative answer from the maintainer of a library that depends on the `anthropic` Python SDK, to a request that the library call `httpx2.alias_httpx()` on import.*

Thanks for the suggestion, but we are declining it for our SDK 1.x release.

SDK 1.x does its HTTP through `httpx2`, the maintained fork of `httpx`. The call you propose makes `import httpx` resolve to `httpx2` and `import httpcore` resolve to `httpcore2` across the whole process. It is for applications only, and a library must not put it on its import path on behalf of its users. It also has to run before anything imports `httpx` or `httpcore`, so it belongs at the very top of an application's entry point. If you own such an application, you can add it there and skip the import edits in your code.

Our side of the migration is a set of import edits:

1. **Removed SDK re-exports.** `anthropic.Transport` and `anthropic.ProxiesTypes` no longer exist, and neither do `AsyncTransport` and `ProxiesDict` in `anthropic._types`. Our signatures now use `httpx2.BaseTransport`, `httpx2.AsyncBaseTransport` and `httpx2.Proxy`, and a proxy URL string is also accepted.
2. **Types of objects the SDK returns.** Each `isinstance` check or annotation on `httpx.Response`, `httpx.Request`, `httpx.Headers` or `httpx.URL` now names `httpx2.Response`, `httpx2.Request`, `httpx2.Headers` or `httpx2.URL`.

```python
import httpx2

def describe(transport: httpx2.BaseTransport, url: httpx2.URL) -> str:
    ...
```